Rosa runs the help desk at a furniture retailer. While reading through the files of a support plugin her team wants to try, she keeps seeing odd words with two tildes in front of them and wonders whether someone forgot to fill in a template.

Nothing was forgotten. In the Customer Support plugin from Anthropic's knowledge-work-plugins GitHub repository, plugin files write `~~category` as a placeholder for whatever tool the user connects in that category. A line that mentions

```
~~support platform
```

might mean Intercom, Zendesk or any other support tool with an MCP server. The placeholder names a kind of tool, and the actual product is the one the user has connected. If Rosa's team connects Zendesk through an MCP server, `~~support platform` in those files refers to Zendesk.